With everything stopped, a developer at a regional theater-ticketing firm counts three environments and asks how many installs it takes to bring the previous version up, and in what order. For self-hosted Claude Managed Agents on Kubernetes, the answer is four `helm upgrade` runs across two of the old release's charts, each with `--wait`.

The server chart goes first, once, from the old archive's top directory:

```bash
helm upgrade cma-server kubernetes/server/chart --namespace cma-server -f cma-server-values.yaml --wait
```

After Helm succeeds, the sandbox chart is deployed once per environment, substituting that environment's Helm release name, namespace and sandbox values file:

```bash
helm upgrade cma kubernetes/chart --namespace cma -f cma-values.yaml --wait
```

If the firm uses autoscaling, the usual server `helm upgrade` doesn't start stopped servers. Autoscaled servers have their own two steps for that.